# Why an easy `httpx2` edit can hide a harder one in the `anthropic` Python SDK 1.x

Version 1.x of the SDK accepts HTTP objects only from `httpx2`, the maintained fork of `httpx`. That covers `Timeout`, `Limits`, the `HTTPTransport(...)`, `AsyncHTTPTransport` and `MockTransport` transports, and any `Client` or `AsyncClient` supplied as `http_client=`. A client from old `httpx` in that argument raises `TypeError` at construction.

When the whole configuration lives in one file that uses `httpx` only for the SDK, swapping `import httpx` for an alias completes the conversion:

```python
import httpx2 as httpx
from anthropic import Anthropic, DefaultHttpxClient

client = Anthropic(
    timeout=httpx.Timeout(60.0, connect=5.0),
    http_client=DefaultHttpxClient(proxy="http://proxy.example", transport=httpx.HTTPTransport(retries=1)),
)
```

Projects with their own middleware often spread it over several files, and an alias in one file does not reach the others. Suppose the transport is defined in a second module:

```python
# tracing.py, not yet converted
import httpx

class TracingTransport(httpx.BaseTransport):
    def __init__(self):
        self._inner = httpx.HTTPTransport()
```

Two things here must change. The base class has to come from `httpx2`, and so does the inner transport that the wrapper delegates to. Fixing the base class alone is insufficient: with an old-`httpx` transport inside, the wrapper passes `httpx.Response` objects to the SDK.

```python
# tracing.py, converted
import httpx2

class TracingTransport(httpx2.BaseTransport):
    def __init__(self):
        self._inner = httpx2.HTTPTransport()
```

The same check applies to `httpx.Auth` flows and to the type annotations on `event_hooks` callables. Start at the arguments of `Anthropic(...)` and follow each object to the module that defines it.